Running an effort sweep, which means trying one prompt at each Claude API effort level, is recommended at two moments. The first is adoption of a Claude model by an app, and the second is tuning of a route. The reasoning comes from what effort does: it sets how many tokens Claude spends on a response, and each model is calibrated differently. Figures gathered on one Claude model therefore describe that model, and a newly adopted model calls for its own measurements.